Does an eDiscovery tool for Claude Enterprise need permission to delete? Not if it only reads chats and files, which `read:compliance_user_data` already allows. Deletion through the Compliance API is a separate grant on a Compliance Access Key. It applies to user chats, files, projects, and code artifacts, and what it deletes is gone permanently. The scope that carries this grant is `delete:compliance_user_data`, and a read-only tool goes without it.